Planning Center, the Claude marketplace listing that connects Planning Center ministry data to Claude, has five tools whose names start with the `groups_` prefix. In the order listed, they are `groups_event_attendances`, `groups_events`, `groups_group_types`, `groups_memberships` and `groups_search`. These five come first in the list of 24 tools, ahead of the tools prefixed `people_`.